**I'm new to the email-agent demo in anthropics/claude-agent-sdk-demos. How does one of those one-click actions actually look up emails?**

An action's handler, the async TypeScript function that runs on click, receives a `context` object. It searches by passing a Gmail-style query string to `context.emailAPI.searchWithGmailQuery` and awaiting the result. The "Summarize CEO Weekly Updates" template filters by sender, subject and age:

```typescript
const query = `from:sarah.chen@company.com subject:"Weekly Update" newer_than:${weeksBack * 7}d`;
const emails = await context.emailAPI.searchWithGmailQuery(query);
```

The template's `weeksBack` parameter counts weeks, so the query multiplies it by 7 to express the window in days. The default of 4 yields `newer_than:28d`. The address `sarah.chen@company.com` is an assumed example written directly into the code, so replace it with your CEO's real address before you use the template.